**My long chat stalls whenever I ask Claude to summarize it. A forum post said I can run the summary in parallel with no special setup. True?**

Running it in parallel is background compaction (async compaction), but it does need setup. The feature is in beta on select models, so your Messages API requests must carry the `compact-2026-09-04` beta header. Claude Platform uses beta headers to open experimental features and new model capabilities before they become part of the standard API. In the Python SDK, pass it through `betas`:

```python
summary = client.beta.messages.create(
    model="claude-opus-5-6",
    max_tokens=16000,
    betas=["compact-2026-09-04"],
    messages=history.copy(),
    compaction={"type": "summarize"},
)
```

Run that call concurrently while the conversation continues. On Amazon Bedrock (bedrock-runtime), the beta goes in the InvokeModel request body instead.